Resolving a customer's question, rather than deflecting it, is the better approach to support in the long run: that belief shaped how Intercom designed its AI agent. Anthropic's case study on Intercom contrasts it with other AI agents that focused on deflecting inquiries. A "deflection engine" would only frustrate customers and get in their way, said VP of AI Fergal Reid, explaining why Intercom never wanted to build Fin, its Claude-powered agent, as one.